**Q: I saw an LSEG folder in Anthropic's financial-services repo. What is it for?**

That folder holds the LSEG Financial Analytics Plugin, a partner-built plugin at `plugins/partner-built/lseg` in the anthropics/financial-services GitHub repository. It uses LSEG financial data and analytics for five kinds of work: pricing bonds, analyzing yield curves, evaluating FX (foreign exchange) carry trades, valuing options and building macro dashboards. The repository, titled Claude for Financial Services, states that nothing in it constitutes investment, legal, tax or accounting advice, and that users are responsible for verifying outputs.